**Q: Which outside market data does the initiating-coverage chart step need, and from where?**

Task 4 (Chart Generation) of the initiating-coverage skill, in the equity-research plugin of Anthropic's anthropics/financial-services repository, uses two kinds of external market data. The first is historical stock price data, which feeds chart 01, Stock Price Performance. The instructions name Yahoo Finance and Bloomberg for it, and say that missing external data should be gathered from those or similar sources. The second is historical valuation multiples, which feed chart 34, Historical Valuation Multiples. That second data set is marked optional in both the prerequisites and the input checklist.